**How often should I call Anthropic's full token refresh sample, and how does it avoid sending a refresh token twice?**

Call it for each customer more often than every 10 minutes. The full refresh sample for Linked billing (Claude Platform OAuth beta) refreshes when the access token has under 10 minutes left, set in the Python version as:

```python
REFRESH_MARGIN_SECONDS = 600
```

More frequent calls guarantee a run inside that margin.

Two safeguards prevent double sends. A per-customer lock is held from reading the stored tokens until the new ones are saved. And before the refresh token leaves the process, the stored record is marked `on_hold` (`onHold` in TypeScript, Java and PHP; `OnHold` in C# and Go), so a crash can't lead to a second send. The sample's lock doesn't reach other replicas.